**Change request: attach our own key to an Enterprise Frontier Safeguards workspace**

**Platform:** Claude Platform on AWS, for an organization with a Legacy Zero Data Retention (ZDR) arrangement. Enterprise Frontier Safeguards (EFS) is in beta.

**Proposed change.** Add a customer-managed key, meaning an encryption key that we supply, to the new EFS workspace. Among the EFS setup steps, this key is the only optional one.

**Implementation.** Create and register the key, then attach it on the workspace's Data retention page at https://platform.claude.com/data-controls/retention. Afterward, check the setup.

**Rollback plan.** None exists for this change. Attaching the key is permanent.

**Side effects.** The key turns off some features, so the approver should confirm which ones before signing. It can also permanently turn on Access Transparency, which records Anthropic personnel access to the data that it covers. Declining the key does not guarantee that Access Transparency stays off, because customer-owned storage can turn it on permanently too.

**Related changes and their rollback:**

| Change | Way back |
| --- | --- |
| Organization access to EFS | Not self-service; contact the Anthropic account team |
| Customer-owned storage (our bucket) | Partial; we can change buckets or stop using ours, but stopping removes the workspace from EFS |
| Customer-managed key | No way back |

**Dependencies to confirm.** Customer-owned storage needs Anthropic Human Review to be off, which makes people at our organization responsible for reviewing Safety Cases. Name those reviewers on this request. Also confirm that the bucket is planned for a single Anthropic organization and is not shared with a second one.